**Does a lockout stick? Last month we stopped an agent from using an MCP server, and now a rollback of self-hosted Claude Managed Agents means restoring a backup that predates it.**

Don't count on it. On a release with workload authorization grants (beta), a restore leaves you two jobs: repeat each deletion made after the backup, and stop the agent's access again.

Stopping access means removing the MCP server's entries and toolsets from the agent and from each subagent that any of its versions lists, having the authorization server refuse them and revoke their tokens, restarting your servers, and revoking any other vault credential for that MCP server where it was issued. Leave the `wag` credential and its vault in place. Do both jobs before you put the removed hosts back in the `mcp` lists and `CMA_MCP__ALLOWED_HOSTNAMES`.